**How can I label my Managed Agents sessions with my own ticket numbers and a readable name? Any limits?**

Both fit in the body of `POST /v1/sessions` in the beta Claude API. The optional `metadata` parameter attaches arbitrary key-value pairs with string values. You can have at most 16 pairs, with keys up to 64 characters and values up to 512 characters. The optional `title` is a human-readable name for the session, limited to 500 characters.

```json
{
  "agent": "YOUR_AGENT_ID",
  "environment_id": "YOUR_ENVIRONMENT_ID",
  "title": "Fix flaky checkout test",
  "metadata": {
    "ticket": "4821",
    "team": "payments"
  }
}
```

The ticket number is quoted because metadata values are strings.